Deciding what to create next is the marketing decision that one Claude marketplace plugin says it supports. According to the plugin's listing, marketers who use it can make that decision faster and in a data-driven way. The claim comes from Motion, and the plugin is Motion Creative Analytics, which links Claude to Meta ad data for analyzing ad creative and competitor ad libraries.